JJ Englert of Tenex presents the "Where the frontier is" portion of "Claude for Security Leaders: Cyber 101 Virtual Workshop with Tenex," a session from Anthropic and Tenex. Englert walks through what changed in security during the year, under three topics: why an exploit that used to take weeks can now take an hour, why defense has to be a loop and not a queue, and where a security team's judgment still matters most.